Sometimes Claude Tag needs a Google Cloud service that deals in credentials, yet every request to that service through the connection is refused. Such services are on a list that the connection blocks completely while one checkbox is selected. The admin's option is to clear that checkbox, **Block requests that mint new credentials**, and rely only on IAM grants. Leaving it selected has a gap too: on services outside the list, it doesn't check tool calls to Google's Model Context Protocol (MCP) endpoints.